**Q: Security engineer here. What controls does Anthropic list for running Claude on sensitive legal data?**

Anthropic's Claude for legal teams page covers this under the heading "Configured for sensitive data." It says Claude can be run in sandboxed containers, and it lists three controls that are built into the SDK: network controls, credential isolation, and audit logging. This appears among the points aimed at teams embedding Claude into a legal platform or product through the API and the Agent SDK. The full list to carry into a review is therefore sandboxed containers, network controls, credential isolation, and audit logging.